# Access request review: two API keys for plugin tooling

**Request.** The tools team asks for Enterprise Admin API keys for two jobs that use the Plugins API in our Claude Enterprise organization. Both call `/v1/organizations/plugins/{plugin_id}/versions`, and the HTTP method determines the scope.

**Job 1: changelog dashboard. Approved with `read:plugins`.** It sends `GET` to list a plugin's versions. Results arrive newest first by `created_at`, so the top row is the version named in `latest_version_id`. The team's `limit=50` lies within the allowed 1 to 1,000, and the Python SDK loop continues through later pages without extra code:

```python
client = anthropic.Anthropic()
plugin_id = "plugin_01Hq3vX8kZcN2mB7pR4tY9wL"

for version in client.organization.plugins.versions.list(plugin_id, limit=50):
    print(f"{version.id}: {version.manifest_version}")
```

**Job 2: publisher. Approved with `write:plugins`.** It sends `POST` to upload a version and receives the new version in the response.

**Limits that the scope does not lift.** The publisher can add versions only to organization-owned plugins in a `manual` marketplace. A member's own plugin answers `403`. A plugin whose marketplace is synchronized from Git answers `400`, and its changes belong in the repository.

**One behavior to change.** The publisher's draft sets `served_version_id` automatically whenever an upload is not served. That case is rare but real on a plugin that is not pinned: an upload can be stored without being served, for instance while a version saved in claude.ai waits for its scan. Setting `served_version_id` to the new version serves it and also pins the plugin. A pinned plugin cannot be unpinned through the API or in claude.ai, and later uploads stop being served automatically. We ask that a person approve this step.